# A conversation about the output cap for a Claude Fable 5.2 coding agent

**Priya:** Our agent's turns are nearly all short. I want `max_tokens`, the per-response cap on the Messages API, at 16,384.

**Tomás:** The typical turn isn't what the cap decides. One turn longer than the cap ends the entire attempt. On Anthropic's internal repository tasks, just 1.7% of Claude Fable 5.2's turns went past 16,384 tokens when a higher cap allowed it, and a 16,384 cap still ended 85% of attempts.

**Priya:** What did that do to results?

**Tomás:** At default effort, Claude Fable 5.2 solved 20.3% at $27.96 USD per solved task, at list prices. At 64,000 it solved 77.4% at $24.42 USD, and at 128,000 it solved 78.2% at $24.52 USD.

**Priya:** And Claude Opus 5.5?

**Tomás:** The low cap ended 25% of its attempts. It solved 57.6% at 16,384 and 75.6% at 64,000, with a solved task costing $5.38 USD either way. Compare caps within one model only, because the two models ran separately.

**Priya:** Suppose we keep 16,384 and retry the ones that get cut off.

**Tomás:** That rarely helps. Most fail again under the same cap, and if the retry uses a bigger cap, the truncated attempt is on the bill too.

**Priya:** Then which value?

**Tomás:** For agentic work, 64,000. Use 128,000, which is the maximum, if even one cut-off attempt is expensive for us. Responses that large should be streamed, and our harness should record `stop_reason: max_tokens` as a failure.